**`test_mint`**

`test_mint` is a string field on the Compliance API activity `ccr_agent_proxy_anthropic_oidc_token_minted`, which records identity tokens minted by the Claude Code agent proxy. It is set when the token came from the gateway verification test that runs while an admin registers a custom-gateway audience. The value "wrong_subject" marks the probe token, which the gateway must reject. The value "right_subject" marks the control token, which the gateway must accept. Tokens minted for live sessions leave `test_mint` empty.